A freelance web developer named Tomás has a mixed list for Friday: check that a client's new site works, capture images of its pages for a report, pull prices from a public catalog into a table, and complete a long online form. He would like one tool that lets Claude help with all four jobs.

Browser Use, a plugin in the Claude marketplace that gives Claude a real browser, covers them according to its listing. The listing says to use it "whenever a task involves a website or web app" and names six uses: browsing, scraping and data extraction, filling forms, testing sites, taking screenshots and automating web workflows.

Each job on his list matches one of those uses. The site check is testing, the images are screenshots, the price table is scraping and data extraction, and the last item is form filling.